The Computer Toolset Quickstart is the minimal VNC example of Claude's computer toolset, `computer_toolset_20260801`, in the Claude Quickstarts repository (anthropics/claude-quickstarts on GitHub). Written in Python and TypeScript, it contains a small driver for one desktop over VNC, which uses the RFB protocol with no VNC library. It also has a script that runs the driver with the tool runner and a script that exercises it without a model. The example shows the interface and is not production code.